**Feasibility assessment: request annotation with Anthropic SDK middleware**

*Proposal.* Two applications, one in TypeScript and one in Ruby, should annotate every request that they send to Claude without touching each call site.

*Is there a suitable feature?* Yes. The Anthropic SDK offers middleware, also called an interceptor, which runs custom code before a request is sent and after its response is received. Request annotation is one of its intended uses, along with logging, custom retries and a fallback model for declined requests.

*Does it fit both languages?* Both SDKs register several middleware at client creation with `middleware: [first, second]`. They differ in how a middleware forwards the request to the next handler: TypeScript calls `next(request)`, and Ruby calls `call_next.call(request)`.

*Which platforms are covered?* Middleware is stable on all of these:

- Claude API
- Amazon Bedrock
- Amazon Bedrock (bedrock-runtime)
- Claude Platform on AWS
- Claude Models on Google Cloud (Anthropic managed)
- Claude Models on Google Cloud (Google managed)
- Microsoft Foundry

*Which models are covered?*

| Family | Supported model IDs |
|---|---|
| Fable | `claude-fable-5-2`, `claude-fable-5-1`, `claude-fable-5` |
| Mythos | `claude-mythos-5-2`, `claude-mythos-5-1`, `claude-mythos-5`, `claude-mythos-preview` |
| Opus | `claude-opus-5-6`, `claude-opus-5-5`, `claude-opus-5`, `claude-opus-4-8`, `claude-opus-4-7`, `claude-opus-4-6`, `claude-opus-4-5-20251101` |
| Sonnet | `claude-sonnet-5-6`, `claude-sonnet-5-5`, `claude-sonnet-5`, `claude-sonnet-4-6` |
| Haiku | `claude-haiku-5-5`, `claude-haiku-4-5-20251001` |

*Finding.* The proposal is feasible if each application uses a listed model on a listed platform.